The `disputed` label marks a contested conformance test under SEP-2484, a Model Context Protocol (MCP) proposal created 2026-03-27. An implementer who believes a merged test contradicts the specification opens an issue in the conformance repository and cites the specific spec text. The test is considered disputed once a conformance maintainer applies the label. Until the dispute is resolved, that test does not affect SDK tier assessments under SEP-1730 (SDK Tiering).